**Which jobs in an Agent Skill justify a validation step between planning and acting?**

Four kinds of work call for plan-validate-execute, the pattern in which Claude writes a structured plan file and a script checks it before Claude carries it out:

1. Batch operations
2. Destructive changes
3. Complex validation rules
4. High-stakes operations

Updating 50 PDF form fields from a spreadsheet is a batch operation, so it fits. The Skill has Claude produce a `changes.json` plan, runs a validator on it, and applies the changes afterward. If the task your Skill handles matches any item on the list, build its workflow as analyze, create plan file, validate plan, execute, verify.